**I copied my `Authorization: Bearer $ANTHROPIC_API_KEY` header into the AWS version of the rate limits call. That's the right auth, isn't it?**

That header belongs to requests sent to `api.anthropic.com`. When you call the beta List Workspace Rate Limits endpoint (`GET /v1/organizations/workspaces/{workspace_id}/rate_limits`) on Claude Platform on AWS, the request is signed with AWS SigV4, AWS's request-signing scheme, instead. In curl, two options handle it:

```bash
--aws-sigv4 "aws:amz:$AWS_REGION:aws-external-anthropic" \
--user "$AWS_ACCESS_KEY_ID:$AWS_SECRET_ACCESS_KEY"
```

The first option names your region and the signing service, which is `aws-external-anthropic`. The second supplies your AWS access key ID and secret access key, joined by a colon. Remove the bearer header and use these in its place, together with the `x-amz-security-token` and `anthropic-workspace-id` headers that Anthropic's AWS example also sends.